**New to this, sorry. We have a federation rule set up, and I want to check which workspaces it has and attach another one. Is there a call for that in Anthropic's TypeScript SDK?**

There is, in beta. A federation rule's workspaces have their own nested resource, `client.beta.organization.federation.rules.workspaces`. To see the workspaces, call `list(federationRuleID, { ...params })`, which sends GET /v1/organizations/federation_rules/{federation_rule_id}/workspaces and returns a `BetaFederationRuleWorkspacesPageCursor`. To attach one, call `add(federationRuleID, { ...params })`, which sends POST to the same path and returns a `BetaFederationRuleWorkspace`. The method is named `add`, not `create`.

```ts
const ruleWorkspaces = client.beta.organization.federation.rules.workspaces;

const page = await ruleWorkspaces.list(federationRuleID, { ...params });
const added = await ruleWorkspaces.add(federationRuleID, { ...params });
```

For both of these methods the first argument is the federation rule's ID.